No Canva API call should happen until the business owner has seen the posting calendar as a table and explicitly said "looks good." That rule covers even one call, and it puts agreement on the schedule ahead of any design work. It comes from the gotchas file of the social-content-engine skill, part of Anthropic's small-business plugin in the anthropics/knowledge-work-plugins repository. The approval step that the rule protects is named Checkpoint 1, or calendar approval.